`output_config.format` is where the value of the deprecated `output_format` parameter moves when structured outputs code goes from Claude Opus 4.5 or Claude Opus 4.1 to Claude Opus 5.6. Ruby spells it `output_config.format_`, Java and PHP use `outputConfig.format`, and C# and Go use `OutputConfig.Format`. If the old parameter stays in the request body, the API returns a 400 error unless the request also has the `structured-outputs-2025-11-13` beta header. For a request body held in a Python dictionary named `body`, the move looks like this:

```python
body.setdefault("output_config", {})["format"] = body.pop("output_format")
```